**Two runs open at once: whose thread is this?**

With two workflow runs open in one Claude Managed Agents (beta) session, thread status events from both land on the session's stream. A workflow run executes a program that runs many agents, each in its own thread. Build a lookup as threads appear: on every `session.thread_created` event, record the thread under the `workflow_run_id` it carries. Later status events can then be routed by the thread they name in `session_thread_id` (Java `sessionThreadId`, PHP `sessionThreadID`, C# and Go `SessionThreadID`).